Your forward proxy's name is missing from the `path` lines for one of the `relay.anthropic.com` hostnames after a `doctor` run on a Claude Enterprise MCP tunnel client. The check hasn't passed, so stop and leave the direct route to Anthropic open. The repair has four parts: give the tunnel client the proxy's address, drop each `NO_PROXY` entry matching that hostname, apply the change, and repeat the check. Helm users put the address under the `tunnel.client.extraEnv` value.